Why might a Claude Tag Bundle cover a repository today that it didn't cover earlier, with no edit to its lists? The Bundle may hold an entry like `acme-labs/*`. That `owner/*` form takes in every repository reachable in the named GitHub organization, later ones included. What counts as reachable depends on an installation in the connected GitHub organization, namely that of Claude's GitHub App, through which Claude reaches repositories. The Claude Tag API that exposes these entries is in beta for Claude Enterprise organizations only.